**Q: What fields go in a skill registry entry for a host that mixes local and MCP skills?**

The illustrative host design in SEP-2640 (the Model Context Protocol Skills Extension, created 2026-04-23) has the host keep a single internal registry of skills, and each entry records two kinds of information:

- **What the skill is:** its `name` and `description`, taken from the entry's `frontmatter`.
- **Where it came from:** for a filesystem skill, the local directory; for a skill served over MCP, the identity of the server together with the resource URI of the skill's `SKILL.md`, such as `skill://refunds/SKILL.md`.

The host later uses the recorded origin to decide whether to read the skill from disk or from the server. This layout is a recommendation from the SEP's implementation guidelines and is not part of the normative specification.